An agency maintains chatbots for a dozen restaurants, each pinned to a Claude model ID in a config file. The lead developer wants to know which bots need an audit because they edit conversation history before resending Claude's reasoning.

The relevant feature is the prefix check on thinking blocks, a stable part of Claude Platform. It compares `system`, `tools`, and earlier messages with what preceded each returned thinking block. These model IDs support it:

```
claude-fable-5-2
claude-mythos-5-2
claude-fable-5-1
claude-mythos-5-1
claude-opus-5-6
claude-opus-5-5
claude-sonnet-5-6
claude-sonnet-5-5
claude-haiku-5-5
```

These are the models with preserved thinking. A bot that calls any of them and sends thinking blocks back gets the check on each such request, so it belongs in the audit. A bot that calls no model with preserved thinking has nothing to change.